**Q: To survive long disconnects in SSH remote sessions, I raised `inferenceCredentialHelperTtlSec`. That makes the token last longer, doesn't it?**

No. `inferenceCredentialHelperTtlSec` controls how long Claude Desktop caches your credential helper's output on the device; it has no effect on how long the token is valid. What you need is a longer-lived token from the helper itself. If your provider or gateway permits it, issue a token that covers your longest turn plus at least the `inferenceCredentialHelperTtlSec` value. This approach is preferred over a static key because the token still expires. It does go against the advice to prefer short-lived tokens, since a copy taken from the host works until it expires or you revoke it.